An embedded-systems engineer assumes that Claude Code saves processing work file by file: once a large header has been read, she expects it to stay cheap no matter what else changes earlier in the request.

Prompt caching in Claude Code does not operate that way. There is no per-file or per-segment caching. The API compares the start of each request, called the prefix, with content it recently processed. On a normal turn the prefix is the entire previous request, and only the latest exchange is new.

The match is exact. A change anywhere in the prefix recomputes everything after that point, including her header file if it sits later in the request, even though the file's text is the same. What protects the cache is leaving earlier content alone: adding to the conversation keeps the prefix valid, while changing the system prompt invalidates everything.